Sorting failed dynamic workflow runs by cause in Claude Managed Agents (beta) starts from what went wrong. A run that outlived its lifetime reports `timeout_error`, and one that exceeded its thread limit reports `thread_limit_error`. A failure of the workflow itself gives `program_error`. `unknown_error` covers three cases: the server couldn't continue, a further server limit on workflows was exceeded, or an unrecoverable error terminated the session. Anything unfamiliar counts as a generic failure under a `result.type` of `"error"`. All of these values are read from `result.error.type`.